Under `ant profile`, the Claude Platform `ant` CLI groups the subcommands that read and change profile state directly. A profile is the name under which the CLI stores a sign-in along with its organization and workspace. `list` enumerates the profiles, `get` displays one of them, and `set` writes a single setting. In the example, `get` and `set` target a profile through the `--profile` flag.

```bash
ant profile list
ant profile get --profile staging
ant profile set workspace_id wrkspc_01... --profile staging
```